**Timeline: How a Payroll Crunch Appears in the cash-flow-snapshot Worked Example**

The cash-flow-snapshot skill in Anthropic's Small Business plugin has a worked example built on illustrative data for a small services business. Step 3 of the skill moves each invoice to an adjusted receipt date, calculated as the due date plus the customer's historical mean payment lag (the average number of days that customer pays late). Placing those dates beside payroll gives this sequence:

- **April 10:** Acme Corp's USD 8,400 invoice is due. Acme's mean lag is 18 days.
- **April 15:** Payroll of USD 22,000 hits.
- **April 22:** BlueSky LLC's USD 14,200 invoice is due. BlueSky's mean lag is 7 days.
- **April 28:** Acme's payment is expected (April 10 plus 18 days).
- **April 29:** BlueSky's payment is expected (April 22 plus 7 days).

Added up, the 0–30 day window shows USD 22,600 of expected inflows against USD 22,000 of outflows, a net of +USD 600. The order of events matters more than that total, since payroll is due before either receivable clears.

Step 5 flags two kinds of risk from this ordering. The first is a payroll crunch, which arises when payroll falls before the lag-adjusted receivables arrive. It is assessed on low-band inflows, the low end of the forecast's confidence range. Those inflows are USD 0 through April 14, so the shortfall risk is up to USD 22,000, the whole payroll. The example recommends confirming receivables timing with Acme and BlueSky before April 14.

The second is late-payer risk, where a customer's habitual lag pushes its invoice past the payroll date. Acme's invoice is due five days before payroll but is expected thirteen days after it.